**First test of a new Okta federation: what should come back?**

Two things confirm that Anthropic accepted a JWT issued by Okta: a new credential, and a lifetime for it. In Workload Identity Federation for the Claude API, where an Okta JWT is swapped for a short-lived Anthropic token, the credential is a string whose first characters are `sk-ant-oat01-`, and it is returned as `access_token`. The lifetime is measured in seconds, not minutes or milliseconds, and is returned as `expires_in`.